# The Claude Code prompt library and its sources

Claude Code has a prompt library, a page of ready-made prompts to copy and paste, each tagged by task and by role. It serves two occasions: trying a way of working you have not used before, and getting moving when you are unsure where to start. The prompts are starting points rather than scripts, so details such as file names and numbers should be replaced with your own before sending. One entry, for getting oriented in a new repository, reads:

```text
give me an overview of this codebase: architecture, key directories, and how the pieces connect
```

The patterns behind the prompts come from four published Anthropic resources.

**Common workflows** offers step-by-step guides for the core tasks in Claude Code.

**Best practices** covers prompting patterns and project setup. Where Common workflows walks through a task, Best practices deals with how to phrase requests and prepare a project.

**"How Anthropic teams use Claude Code"** is a post on the claude.com blog. It describes real workflows from Anthropic's engineering, product, design, and data teams, and deep-dive posts extend it to legal, marketing, and cybersecurity.

**The Scaling agentic coding guide** is Anthropic's enterprise adoption guide. It is published as a PDF under the title "Scaling agentic coding across your organization".

The library's entries reach well beyond writing code. Beside prompts for failing tests and merge conflicts sit prompts for reviewing a launch post before it goes to legal and for generating new ad headlines from performance data.